**Q: One-click installs are so convenient. What's the harm if the MCP client just runs the setup in the background?**

SEP-1024, a Model Context Protocol (MCP) proposal created on 2025-07-22, names two attack vectors that describe exactly this. The first is silent command execution: during a one-click install of a local MCP server, the client can automatically run commands embedded in the configuration without the user reviewing or agreeing to them. The second is lack of visibility: users have no insight into what is being executed on their machines. That blindness opens opportunities for data exfiltration, system compromise and privilege escalation. SEP-1024 answered with a mandatory consent dialog shown before any install command runs.